Fatima, an admin at a healthcare software vendor, spent twenty minutes hunting for a registration form for the free vulnerability-scanning credits her colleagues mentioned. She is also puzzled that some older scans were billed at the usual rate.

There is no form to find. The launch offer for Claude Security (in beta on Claude Enterprise plans) needs no sign-up and ends December 31, 2026. Its promotional credits, up to $25,000 in each of two consecutive months, apply automatically to usage in the new Claude Security experience. Projects that were moved to the new experience are covered too.

Her older charges are explained by the offer's boundary. Usage in the earlier version of Claude Security was not covered, and scans that ran there were charged as usual. Once a project is in the new experience, its usage draws on the credits without any action from Fatima.